A ski shop's sizing advisor was started on Claude Sonnet 4.6 because the developer assumed that an older model must be the budget choice. On Claude Platform, older models might still be available, but the latest ones are the recommended default where possible, and several have lower base prices.

| Newer models | Input / output per MTok | Older models | Input / output per MTok |
| :-- | :-- | :-- | :-- |
| Claude Sonnet 5.6, 5.5, 5 | $2 / $10 | Claude Sonnet 4.6 | $3 / $15 |
| Claude Opus 5.6, 5.5 | $4 / $20 | Claude Opus 5, 4.8, 4.7, 4.6, 4.5 | $5 / $25 |
| Claude Fable 5.2 | $8 / $40 | Claude Fable 5.1, 5 | $10 / $50 |

MTok stands for million tokens. The advisor can move to `claude-sonnet-5-6`, using Anthropic's migration guides, and pay less per token.